# Design note: the report schema of the vulnerability detection agent

The Claude Cookbook's vulnerability detection agent (Claude Agent SDK for Python, `claude-opus-4-7`, April 22, 2026) ends by turning triaged security findings into JSON. This is the schema it uses:

```python
REPORT_SCHEMA = {
    "type": "object",
    "properties": {
        "findings": {
            "type": "array",
            "items": {
                "type": "object",
                "properties": {
                    "id": {"type": ["string", "null"]},
                    "category": {"type": ["string", "null"]},
                    "severity": {"type": "string", "enum": ["critical", "high", "medium", "low"]},
                    "file": {"type": ["string", "null"]},
                    "description": {"type": ["string", "null"]},
                    "recommendation": {"type": ["string", "null"]},
                },
                "required": ["id", "category", "severity", "file", "description", "recommendation"],
            },
        }
    },
    "required": ["findings"],
}
```

**Shape.** The top level is an object that must contain a `findings` array. Each element must carry all six keys.

**Required, yet nullable.** Listing every key in `required` is meant to stop the model from quietly leaving a field out. A field that does not apply, such as a recommendation that does not exist yet, is set to `null`, which `"type": ["string", "null"]` permits. The model therefore has no decision to make about which keys are optional.

**The exception.** `severity` cannot be null. It is always one of four lowercase strings: `critical`, `high`, `medium` or `low`. The remaining five fields accept a string or null.

**Delivery.** The schema travels in the prompt, serialized by `json.dumps(REPORT_SCHEMA, indent=2)` under a `## Schema` heading, with the triage output under `## Triaged findings`. The instructions ask for strict JSON, every field present, null where not applicable, and neither prose nor code fences around it.

**Known gap.** A schema written into a prompt is an instruction, and the notebook does not check the reply against it. Production code should validate with `jsonschema` and retry when validation fails.